**Pull request description: add Claude Opus 5.5 rules to our request builder**

**Summary.** Our request builder targets the Claude API, Claude Models on Google Cloud (Google managed) and Amazon Bedrock. This change makes it produce valid Messages requests for Claude Opus 5.5 (`claude-opus-5-5`), following the rules announced with the model on September 22, 2026.

**Change 1: drop `thinking` on every platform.** Claude Opus 5.5 shipped with always-on adaptive thinking. Both of these values returned a 400 error:

```
thinking: {"type": "disabled"}
thinking: {"type": "enabled", ...}
```

The builder now omits the field for this model, and callers set thinking depth through the effort parameter.

**Change 2: stop forcing tool calls.** `tool_choice` tells the model how to select among tools. Its types `any` and `tool` produced a 400 error on Claude Opus 5.5, the same behavior as on Claude Fable 5.1. The builder maps both to `auto` and turns on strict tool use.

**Change 3: select the computer use tool by platform.** This rule is the only one of the three that branches.

| Platform | Computer use on Claude Opus 5.5 |
|---|---|
| Claude API | `computer_toolset_20260801` required; `computer_20251124` returned 400 |
| Claude Models on Google Cloud (Google managed) | `computer_toolset_20260801` required; `computer_20251124` returned 400 |
| Amazon Bedrock | `computer_20251124` kept working |

The Bedrock path is therefore untouched, and the other two paths switch to the toolset.

**Tests.** New unit tests assert that a request built for `claude-opus-5-5` has no `thinking` key, never uses `tool_choice` type `any` or `tool`, and names `computer_20251124` only when the target is Amazon Bedrock.